Working with a webpage can mean reading its structure, or it can mean looking at how it appears on screen. Claude Platform supports both in one tool. On the structural side, Claude uses the accessibility tree, the page's elements, its forms, and the open tabs. On the visual side, it relies on screenshots and coordinates in the viewport. The browser itself belongs to the developer's application, which runs it while Claude navigates, reads, and interacts. This capability is called the browser use tool.